`stream.get_final_message()` in the Anthropic Python SDK gives code the streamed Claude reply, from which it can read `stop_reason`, the reason Claude stopped writing. Call it once the loop over `stream.text_stream` ends. The check matters because a Messages API stream can end with no error and still leave the reply incomplete. Below, `client` is `anthropic.Anthropic()`, and `...` stands for the `model`, `max_tokens` and `messages` arguments.

```python
with client.messages.stream(...) as stream:
    for text in stream.text_stream:
        print(text, end="", flush=True)
    print(stream.get_final_message().stop_reason)
```